**Q: We're about to roll out the Claude Code Security Reviewer Action, and my plan is to write a full set of false positive rules from scratch before the first run. That's the recommended way to begin, right?**

The documentation recommends a different starting point. Its first best practice for custom filtering is "Start with defaults": begin with the default instructions and modify them based on the false positives you encounter. A false positive here is a finding the action reports that is not a real vulnerability. The defaults are tuned to work well for most applications, and the action uses them whenever no custom file is given. When your own reviews show what needs changing, you supply your criteria in a text file through the `false-positive-filtering-instructions` input.